**Q: How do I check that a Managed Agents webhook hitting my FastAPI server is genuine, and where's the session id in the payload?**

The Claude Cookbook's reference Python handler for Claude Managed Agents (published April 8, 2026) computes an HMAC-SHA256 hex digest of the raw request body, keyed with the `whsec_...` signing secret from the Console. It compares that to the `x-anthropic-signature` header with `hmac.compare_digest` and returns 401 on mismatch:

```python
import hmac
import hashlib
import json
from fastapi import FastAPI, Header, HTTPException, Request

app = FastAPI()
WEBHOOK_SECRET = "whsec_..."  # from Console, load from your secrets manager

def verify(body: bytes, sig: str) -> bool:
    expected = hmac.new(WEBHOOK_SECRET.encode(), body, hashlib.sha256).hexdigest()
    return hmac.compare_digest(expected, sig)

@app.post("/webhooks/anthropic")
async def receive(req: Request, x_anthropic_signature: str = Header()):
    body = await req.body()
    if not verify(body, x_anthropic_signature):
        raise HTTPException(401)
    event = json.loads(body)
    session_id = event["resource_id"]
```

The session id is `event["resource_id"]`. The handler then branches on `event["event_type"]`, handling `session.status_idled` and `session.budget_reached`, and returns `{"ok": True}`.